**Lockfile checklist for web teams calling the Claude Files API from PHP, Ruby, TypeScript or Python**

The Files API stores an upload once and returns a `file_id` for later requests. Anthropic's SDKs expose it twice: a stable namespace for regular calls, and a beta namespace for Files features still in beta. Run through these steps before bumping an SDK version.

1. **Search for beta-namespace calls.** In Python, TypeScript and Ruby, look for `client.beta.files`. In PHP, look for `$client->beta->files` and for classes from `Anthropic\Beta`.

2. **Read the installed version and compare it with the cutoff.** The beta namespace quit sending `files-api-2025-04-14` at these releases:

   | SDK | Cutoff release |
   | --- | --- |
   | PHP | 0.45.0 |
   | Ruby | 1.67.0 |
   | TypeScript | 0.122.0 |
   | Python | 1.2.0 |

3. **Work out which side of the cutoff each call is on.** Below it, the beta namespace's types mirror what `files-api-2025-04-14` returns. At or above it, you get the same shapes as the stable namespace, with type names that begin with `Beta`.

4. **Hold back if you depend on the old types.** Remain on a pre-cutoff release until that code has been migrated, and upgrade afterward.

5. **Move regular calls to the stable namespace.** That is `client.files` in Python, TypeScript and Ruby, and `$client->files` in PHP. The Files API itself is out of beta and needs no beta header.

6. **Keep the beta namespace only where a beta feature calls for it.** All four SDKs take the feature's beta name in `betas`.